Two of the first checks in the On-Call Kit's deploy-rollout triage reference test whether code is really at fault. One separates "our change is bad" from "the deploy machinery is bad" by looking at the deploy system's own error rate and queue, not just the service's. Its example metric names are `deploy.pipeline.state` and `deploy.queue.age`. The other says to pull the full log of one representative failed deploy from the log store instead of relying on the summary line, because deploy "failures" are frequently admission/policy rejections or quota errors masquerading as code problems.